Calling the Claude API without a static key is possible by using short-lived tokens issued by the caller's own identity provider in place of a long-lived API key. Anthropic names this feature Workload Identity Federation (WIF), and its changelog entry gives API as the account type to which the feature applies.